**Q: While attesting to a security control in claude.ai, I was asked a question and typed out an answer. Where did that text go?**

Your text was saved as the attestation's comment. The Security posture page in claude.ai can ask a question when someone attests, meaning when they record how the organization stands on a security control, and the written answer saved with that attestation is called its comment. Anthropic stores the comment as one of the attestation's two parts. The other part is the fields, which include the control, the value (Completed, Accepted risk, or Failed), and the account of the person who attested. In an organization that cannot save comments, the page displays no comment box and asks for no answer.